Retention period, as used for customer-owned storage in Enterprise Frontier Safeguards (EFS, beta), names how long Sealed Safety Data stays in the customer's bucket. It's a limited number of days, measured after the customer sends the request. On Claude Platform it's up to 28 days, and Claude Models on Google Cloud (Anthropic managed) has the same figure. Sealed Safety Data refers to prompts, responses, and model reasoning that are encrypted in Anthropic's format.